Tagging one Claude API call with a conversation ID for OpenTelemetry tracing can be done right at the call site in the Anthropic Go SDK. After the context and the request parameters, `client.Messages.New` accepts request options that apply to that call. To supply an ID such as `"conv_42"`, add `option.WithOpenTelemetryConversationID`.

```go
message, err := client.Messages.New(
    ctx,
    params,
    option.WithOpenTelemetryConversationID("conv_42"),
)
```